**Q: When a machine box gets tight on the Claude for Manufacturing floor schematic, it just shrinks the font or leaves status to the colour, doesn't it?**

It does neither. The `daily-production-report` skill rules out status by colour alone: every machine prints a word or glyph with its state. The state words are `OK`, `WATCH`, `POOR`, `DOWN`, `NO DATA`, `OEE N/A` and `UNCONFIRMED`, and none is ever dropped to make room.

The machine's name gives way first. It is abbreviated on the schematic, and the full name appears in the table. Text also has a minimum size, the house style's `--text-xs`. A name that does not fit at that size is shortened, never shrunk.